**Briefing: questions and answers on Revvity Signals AI**

*What is Revvity Signals AI?*
It is an entry in the Claude marketplace, found at claude.com/marketplace/plugins/revvity-signals-ai. The page carries an "Add to Claude" link.

*What does it connect?*
It links Claude.AI assistants with Revvity Signals, which the listing describes as a scientific intelligence platform. The stated purpose is to give natural language access to the Signals electronic notebook.

*How many tools does the listing show?*
It shows one. That tool is named the Revvity Signals AI Connector.

*Is it limited to searching the notebook?*
The listing says that it is not. It invites users to "go beyond search" and names five kinds of output that can be generated: insights, summaries, reports, comparisons and recommendations.

*What are those outputs based on?*
By the listing's account, they are grounded in three things: trusted scientific data, provenance and workflow context. Provenance means the origin of a piece of data. The word "trusted" is the listing's own description.

*What result does the listing claim?*
Its description ends by saying that these generated outputs turn "information into understanding, decisions and action."